**Q: New to this. What do I put in a Claude Messages API request to connect a remote MCP server?**

The MCP connector (beta flag `mcp-client-2025-11-20`) needs two parameters, and they are required together. The first, `mcp_servers`, is an array of connection definitions that says where each server is and what it is called:

```json
[{"type": "url", "url": "<server URL>", "name": "<server-name>", "authorization_token": "<optional>"}]
```

The second is `tools`, which must include an `mcp_toolset` entry that refers to the server by name:

```json
[{"type": "mcp_toolset", "mcp_server_name": "<server-name>"}]
```

You can leave out `authorization_token`, since it is optional. You can't leave out either parameter: send both on the same `client.beta.messages.create(...)` call, and Anthropic makes the connection to the server for you.